An internal platform team hosts agents for the sales, support and engineering departments on one self-hosted Claude Managed Agents server. Their current plan is a wiki page asking every agent author to copy the same web limits by hand.

Server-wide web tool settings do this job in one place. Three settings limit every agent on the server: `web_tools.allowed_domains` (only the listed domains and their subdomains), `web_tools.blocked_domains` (block the listed domains) and `web_tools.max_content_tokens` (how many tokens of each fetched page the model reads). The team adds the ones that it wants, choosing either allowed or blocked domains, and applies the change. There is a side effect to plan for: adding any of these settings also turns on the `web_search` and `web_fetch` tools, which are otherwise off by default on a self-hosted server.